**The archive step passes, the removal step fails**

A catering company's script tidies up after each event season: download the claude.ai menu-planning chats, files, and projects, then remove them to reduce clutter. The downloads succeed, but every removal comes back as a 403.

The script's Compliance Access Key holds only `read:compliance_user_data`, the Compliance API scope for retrieving that content. Deleting claude.ai chats, files, and projects uses a separate scope, `delete:compliance_user_data`. The 403 message starts with `Missing required scopes`, lists the key's scopes after `Got:`, and on the delete endpoints lists what is required after `Needed:`.

A primary owner or organization owner can create a Compliance Access Key in claude.ai with both scopes selected: `read:compliance_user_data` for the download step and `delete:compliance_user_data` for the removal step. The developer switches the script to the new key, verifies that it works, and then deletes the old key.